An analyst at a wealth management firm exports raw figures as comma-separated files, builds a workbook, copies the charts into slides and finally prints a report. She would like to see a worked example of Claude handling that whole chain.

Notebook 2 of the Claude Skills Cookbook, "Financial Applications", shows it. The file is `notebooks/02_skills_financial_applications.ipynb` in the `skills/` folder of Anthropic's anthropics/claude-cookbooks repository. Using Skills, which are packages of instructions, code and resources that Claude loads for specific tasks, the notebook explores business use cases with financial data. It covers building financial dashboards with charts and pivot tables, portfolio analysis and investment reporting, and cross-format workflows that run CSV → Excel → PowerPoint → PDF, the same order as her manual routine. It also covers token optimization strategies.